**Q: I was poking through my proxy logs and noticed a bunch of "X-Stainless-something" headers on requests from my .NET app to the Claude API. I never set those. Where do they come from?**

The Anthropic C# SDK sends them. Version 10.0.1, released on 2025-11-18, began sending these request headers:

- `User-Agent`
- `X-Stainless-Arch`
- `X-Stainless-Lang`
- `X-Stainless-OS`
- `X-Stainless-Package-Version`
- `X-Stainless-Runtime`
- `X-Stainless-Runtime-Version`
- `X-Stainless-Timeout`

One more was listed later. Version 12.0.0 of the C# SDK, released on 2025-12-10, included the addition of `x-stainless-retry-count` among its features. If your app uses 10.0.1 or a later version, the SDK client accounts for the headers you saw, even though your own code didn't add them.